**One pattern, several media paths: the Zoom Video SDK for Windows**

The Zoom Video SDK for Windows is a C++ library for custom video sessions. The partner-built Zoom plugin for Claude, kept in the anthropics/knowledge-work-plugins repository on GitHub, covers it in a skill named video-sdk/windows. That skill treats one file, `concepts/sdk-architecture-pattern.md`, as its master document. The file sets out a universal pattern of three steps:

1. Get a singleton, meaning one of the SDK's shared objects: the SDK itself, its helpers, the session or the users.
2. Implement a delegate, the object that holds the event callbacks.
3. Subscribe, then use the feature.

The skill's claim is that a developer who has learned these steps can implement any feature, and its reading lists send people back to the pattern for several kinds of media work.

Raw capture is one of them. Captured video arrives as YUV420 frames and captured audio arrives as PCM, and the skill links both to the subscription side of the pattern. The reverse direction also exists: an application can inject its own video frames or audio into a session, acting as a virtual camera or virtual microphone. For injection, the skill points to what it calls the external source pattern.

Screen sharing carries a warning. The skill marks the subscription to a remote screen share as "DIFFERENT from video!" A developer who wants to view shares is sent first to `examples/screen-share-subscription.md`, then to the architecture document for its event-driven pattern, and finally to `examples/video-rendering.md` to compare share subscription with video subscription.